**`WorktreeRemove` hook failures in agent view (Claude Code v2.1.268)**

A `WorktreeRemove` hook, or git itself, can fail to remove a background session's worktree, and Claude Code then refuses to delete the session. Claude Code v2.1.268 made the refusal message name the cause, including how the hook ended and the start of its stderr. Earlier versions showed only `worktree could not be removed (WorktreeRemove hook failed)` or git's error on the row, and sent the hook's stderr only to the debug log. The row belongs to agent view, the research-preview screen for background sessions that `claude agents` opens.